**Claude Code lists things called Explore and Plan as subagents. What is a subagent, exactly?**

A subagent in Claude Code is a specialized AI assistant that Claude hands part of the work to. It gets a context window of its own, a custom system prompt, and a specific set of tools, and your permission rules still apply to it. The subagent carries out the delegated task and then reports back to the main conversation with a summary. Explore and Plan are two of the subagents that come built in, and general-purpose is another. You can also create custom subagents.